**Q: I tapped "Allow" on a Claude Android widget and regret it. Can I undo that without deleting the whole thing?**

For access to Claude or a connected app, yes. Open the widget's page, tap the menu at the top, tap "Permissions," and turn off the switch. The widget pauses until you tap "Allow" again. If it uses a connected app or a scheduled task's data, the Claude app asks you first, because turning off access deletes the widget's saved data.

Websites work differently: to take back a website's access, you delete the widget. These steps are for custom home screen widgets in Claude for Android, a beta on the Pro, Max, and Ultra plans.